# Lab notebook: three discarded experiments with Claude's prefix check

Goal: find why our agent's replayed `thinking` blocks fail the Claude API's prefix check, which requires the conversation before a block to be unchanged when the block is sent back.

**Entry 1: a zero that proved nothing.** The sample showed no drops. Then I counted replayed thinking blocks and found almost none, because the sample was mostly opening requests and one-line exchanges. A first request has nothing to replay, and a short turn may come back without a thinking block. A harness that strips thinking would have produced the same empty result. New rule: look at the replayed count ahead of the drop count, in every run.

**Entry 2: the wrong key.** I replayed the longer captures with a key from our sandbox organization, although the production organization had generated them. The blocks were dropped, no diagnosis came with them, and the drops revealed nothing about our harness. Replays need a key belonging to the organization behind the capture.

**Entry 3: the tidy capture.** The right key gave a clean replay, yet production still broke. The capture had been rebuilt from our ORM rows, which concealed the re-serialization that the check detects. I moved recording to the HTTP layer, and two separate causes appeared.

**Plan.** The two causes get two diffs. Fixed together, neither improvement could be attributed to its change, and neither could be reverted alone. I will merge the first, measure again, merge the second, and measure once more.